**How do I look up just one thing attached to my agent session?**

*I have a Managed Agents session and I know the ID of one of its resources. Is there a call that fetches only that one?*

Yes. The Claude API has a beta endpoint named Get Session Resource that does exactly this. Send a GET request whose path holds the session ID first and the resource ID last:

```
GET /v1/sessions/{session_id}/resources/{resource_id}
```

A single resource object for that session comes back. Depending on what the ID points to, it describes a GitHub repository, a file, or a memory store. Since the endpoint is in beta, the documented examples include the header `anthropic-beta: managed-agents-2026-04-01` on the request.